**Q: If I enable Claude in Chrome in admin settings, does it just show up for everyone?**

No, the setting alone doesn't put it in anyone's browser. Claude in Chrome is the extension that lets Claude use a person's own Chrome browser, including for web work in Claude Cowork. Team and Enterprise organizations control it from **Organization settings > Claude in Chrome** (claude.ai/admin-settings/browser-extension). Beyond that setting, each user's browser still needs the extension, either deployed to it or installed in it. Plan for both parts: enable it for the organization, and get the extension onto the browsers.